A portfolio associate sees one platform report a household's figures at a level a thousand times larger than another platform does. She needs to know which numbers end up in the brief's totals.

Anthropic's estate-and-tax-brief skill, in the Claude for Financial Advisors plugin, has a rule for this called the Magnitude-Conflict Convention. It applies when two systems were pulled anyway and return the same household at figures apart by orders of magnitude. The skill then tells Claude to do two things: name the conflict, and exclude the outlier's figures from every table and total rather than quoting them as evidence. The associate should find the disagreement stated plainly in the brief, and she should not find the outlying system's numbers in any table or added into any total.